Reading leases, invoices or filings one file at a time is the habit that Kolena's listing in the Claude marketplace proposes to move past. In its place comes an Agent that holds a single set of rules and applies it to each document arriving later. To get there, according to the listing, the user describes the review's fields, checks and judgment calls in natural language, and Kolena does the codifying. This is done through the Kolena connector for Claude.